**How to supply documents, stop and resume during employment-legal setup**

These steps apply to the `cold-start-interview` skill of the `employment-legal` plugin (GitHub repository `anthropics/claude-for-legal`), which interviews you and writes the plugin's configuration.

1. **Start the interview.**

```
/employment-legal:cold-start-interview
```

2. **Provide the information yourself.** The skill restricts Claude to what you type and what you explicitly upload. Your personal Claude history, other conversations, personal notes, ambient context and `~/CLAUDE.md` are off limits. If your company name or similar context already appears in the conversation, Claude is instructed to check with you before using it.

3. **Answer longer questions at your own pace.** When a quick tap is not enough, the skill has Claude say "This one needs a typed answer — I'll wait" and hold until you reply.

4. **Choose how to handle each upload.** For the handbook, termination memos or jurisdiction table, you can paste the contents, share a file path, or say "skip for now." A skip gets flagged as a gap in your configuration so you can fill it later.

5. **Stop when you need to.** Say "pause", "stop", or "let me come back to this". Claude is directed to save a partial configuration at `~/.claude/plugins/config/claude-for-legal/employment-legal/CLAUDE.md`, with this comment at the top:

```
<!-- SETUP PAUSED AT: [section name] — run /employment-legal:cold-start-interview to resume -->
```

Unanswered fields receive `[PENDING]` markers, which the skill keeps distinct from `[PLACEHOLDER]`.

6. **Resume.** Run the command from step 1 again. The skill tells Claude to offer a choice between picking up where you left off and starting over, and not to repeat questions you have already answered.